C2PA signing on the Claude API adds a Content Credential, a signed metadata manifest, to supported image, video, and audio files that Claude produces with the code execution tool and that you download through the Files API. You don't alter your requests or your response handling to get it. What a viewer sees in the file stays the same. The manifest does take up a few kilobytes, so a downloaded file differs in size and checksum from the copy inside the container.